When each sandbox, container, device or tenant should have a separate ngrok endpoint isolated from the others, a control plane can create those endpoints programmatically at runtime. The Ngrok Agent Skills plugin, which can be added to Claude from the Claude marketplace, contains a skill for this one-endpoint-per-workload arrangement. The skill is called provision-sandbox-access.